`MantleClient` (Amazon Bedrock) and `Foundry\Client` (Microsoft Foundry) in the Anthropic PHP SDK lack two conveniences through at least version 1.22.0. They have no `->beta` property, so the beta tool runner at `$client->beta->messages->toolRunner()` cannot be reached. They also don't take `StructuredOutputModel` classes, the SDK's structured output helpers. Code built on either client uses the manual tool loop for tools and a raw schema for structured output.